An `mcp_tool_listing` block records the tool list that the Claude API fetched from an MCP server, and sending the block back pins that list. It arrived on September 22, 2026, in beta, when a `tool_addition` block (which defines a tool inside a mid-conversation system message) became able to hold an MCP toolset as its definition. That required two beta headers together: `inline-tools-2026-09-15` and the MCP connector's `mcp-client-2026-09-15`.